**Resumable Messages beta: Messages API models on four platforms**

Resumable Messages, which continue a paused turn using a resumption token (header `resumption-2026-10-08`), are in beta on the Messages API for the models below. The list holds for the Claude API, Claude Models on Google Cloud (Anthropic managed), Claude Models on Google Cloud (Google managed) and Microsoft Foundry (hosted on Anthropic).

| Family | Versions |
| --- | --- |
| Claude Fable | 5, 5.1, 5.2 |
| Claude Mythos | 5, 5.1, 5.2 |
| Claude Opus | 4.8, 5, 5.5, 5.6 |
| Claude Sonnet | 5, 5.5, 5.6 |
| Claude Haiku | 5.5 |